Ultracode in Claude Code, which opts a session in to large workflow runs, depends on dynamic workflows: turn workflows off and ultracode becomes unavailable too. There is no managed setting that excludes ultracode by itself, so wherever it is available, users can enable it with `/effort ultracode`. An effort cap reduces the effort level an ultracode session runs at, yet it leaves ultracode switched on.